**Two paths from a waiting call on a stopped thread**

Picture two stopped threads in Claude Managed Agents (beta) with async tools, each idle with a call that needs your answer. In the first, you answer, the script either proceeds or is ended by the server, and `budget_reached` appears after the last script closes. That stop was the budget. In the second, stopped for any other reason, your answer or a message can get the agent going again, a subagent's thread stays alive, and the stop's own reason never shows up on an idle event. Both threads first reported `requires_action`.